`@anthropic-ai/claude-agent-sdk` is the npm package name of the TypeScript Claude Agent SDK, Anthropic's kit for programmatically building AI agents with Claude Code's capabilities. The name has two parts: the `@anthropic-ai` scope and `claude-agent-sdk`. One command installs the package:

```sh
npm install @anthropic-ai/claude-agent-sdk
```